An engineer is about to base a virtual-classroom product on the native C++ Zoom Video SDK sample for Windows and asks whether its join code is ready to ship as written.

It needs one change to when audio starts. The production quality review in the Zoom plugin's Video SDK Windows guide found an audio connection timing issue in the Win32 sample and in the C++/CLI Wrapper, the shared bridge that the C# samples use. Both set audio to connect during join. The review says its fix follows the Zoom docs: turn the option off, then start audio once the session has joined.

```cpp
// Current (all samples)
sessionContext.audioOption.connect = true;

// Recommended per Zoom docs
sessionContext.audioOption.connect = false;
// Then call startAudio() in onSessionJoin callback
```

Connecting at join time may bring audio up before the session is fully established.